**Q: Whose job is it to stop a Claude coding agent from wandering into other folders or running commands it shouldn't?**

Your application's. In the coding pairing of Anthropic's text editor tool (`text_editor_20250728`) and bash tool (`bash_20250124`), both tools are client-executed: Claude requests a file operation or a command, and your code carries it out. Which files and commands are accessible is therefore under your control. If the agent operates on untrusted code, add two restrictions. One is a constrained working directory, which limits where the agent can operate. The other is a command allowlist, a list of the commands your application permits bash to run.